Letting an AI assistant reason over both the market and a user's portfolio, while the user stays in control, is the stated aim of one plugin in the Claude marketplace on claude.com. Its listing calls the result a bridge that is safe and transparent. The plugin described this way is Gemini MCP, which brings the Gemini digital-asset exchange into Claude.